**`Its hooks.json hooks do not run` in Claude Code's `/plugin` panel**

`Its hooks.json hooks do not run` is the start of a note that Claude Code can show in a plugin's details in `/plugin`, the interactive panel you open inside a session. The note means that another enabled plugin with the same name registered its hooks instead of this one. Looking for it is the first check when a plugin's hook loads without error but never fires. If the note is absent, move on to the hook's definition and the debug log.